The bookkeeper at a small architecture-rendering studio asks for one monthly figure for Claude. The studio's developer takes the number from the Claude Console's spending pages, then starts adding the costs of the long-running agent jobs on top, assuming that they are tallied somewhere else.

That would count the jobs twice. Usage from Claude Managed Agents (beta) sessions already counts toward the organization's totals in the Console, on both pages:

* **Usage**, at `platform.claude.com/spending/api-usage`
* **Cost**, at `platform.claude.com/spending/cost`

The developer can hand over the organization total as it stands. If the bookkeeper wants to know how the agents contribute, setting **Group by** to **Agent** on the **Usage** page shows token usage by agent, and the Usage and Cost Analytics API groups session usage by `agent_id` or `session_id`.